Someone working on an appointment or meeting, or using Outlook.com, has no way to hold the Claude pane open while navigating, so the safe course is to wait on the current email or event until Claude completes the request. The missing feature is pinning of the Claude for Outlook pane. According to Microsoft, the clients that do offer it are Outlook on the web, Outlook on Mac, and Outlook on Windows in its new and classic forms.